Two tools, `search_flights` and `search_hotels`, make up the tool list of a travel plugin in the Claude marketplace. One name refers to flights and the other to hotels, which are the two kinds of travel option the plugin is described as finding. The plugin that supplies both tools is eDreams, whose marketplace page is claude.com/marketplace/plugins/edreams.